**Which context edits survive adding `thread` to a request**

Adding `thread` to a Claude Messages API request, which starts or continues a message thread (beta), rules out nearly all context editing. The `clear_tool_uses_20250919` edit is refused with status 400. The thinking edit is refused too when its `keep` setting is missing or holds anything other than `"all"`. One combination passes: `keep: "all"` written explicitly on `clear_thinking_20251015`.